**Two kinds of 400 from bucket activation**

Question: Two teammates each got a 400 activating External Storage in Anthropic's Admin API, but only one response listed problems. Why?

Answer: For customer-owned storage in Enterprise Frontier Safeguards (beta), `error.details.error_code` tells them apart. The value `storage_verification_failed` means a bucket check failed, and `error.details.failed_checks` describes the problems. No code means Anthropic refused the bucket's identifying details: the AWS account ID, bucket name or region for Amazon S3, or the region, project number or bucket name for Google Cloud Storage. The `message` then says what to do. This Python snippet handles both, where `body` is the parsed 400 response:

```python
error = body["error"]
details = error.get("details") or {}
code = details.get("error_code")
if code == "storage_verification_failed":
    for item in details["failed_checks"]:
        print(item["message"])
elif code is None:
    print(error["message"])
```